**Decision Guide: Which Workspace Control Fits Which Problem**

Anthropic's Workspaces, introduced in the Anthropic API Console in September 2024, give developers an abstraction layer for their overall organization and their individual API keys. The layer is meant for those who run Claude in several environments, such as development, staging and production, or for several use cases. Each control that a Workspace offers answers a different management problem.

**If the concern is how much a deployment may cost,** use spend limits. A monthly spend limit can be placed on each workspace separately, which provides fine-grained control over API usage costs.

**If the concern is load across deployments,** use rate limits. They are adjustable for every workspace independently. The organization's overall rate limits remain the boundary, and workspace-level adjustments must stay within them.

**If the concern is who has access,** use permissions. Workspaces allow user permissions to be assigned at the workspace level, and Anthropic describes this as improving account security.

**If the concern is where usage and money are going,** use monitoring. API usage and costs are broken down by workspace, so tracking and optimizing resource allocation becomes easier.

Spend limits and usage monitoring both deal with cost, but they do different jobs. The limit sets how much a workspace may spend in a month, and the breakdown shows what each workspace has used and what that usage cost. Rate limits address a separate matter, which is managing load across the various deployments.